A business school student writing about timing asks why an established company would refuse to take several years over a major overhaul. Anthropic's case study on etoro, the trading and investing platform, offers an answer. It says etoro's 2026 plan, which included a new mobile app, a pro desktop platform, an App Store and a new brand, would have taken years on a conventional schedule. Two measures show the size of the job: etoro's original app represented roughly 500 years of engineering work, and a rebrand at that scale typically takes well over a year. The delay mattered because etoro has built its business on arriving early, as it did in social investing and crypto. A multi-year build, the study says, would have meant arriving late to AI.